**What are hooks in Claude Code, and where do I set them up?**

Hooks are user-defined commands, HTTP endpoints or LLM prompts that fire when a specific event happens in Claude's lifecycle, for example a file edit, a tool call or the start of a session. Because they are tied to events, they give you more deterministic control over Claude's behavior. Claude Code accepts hook registrations in three places: `settings.json`, managed policy settings, and the frontmatter of a skill or an agent.